**In-chat preview of an Excel workbook from Claude**

The in-chat preview of an Excel workbook that Claude creates shows only the basic structure. Several things in the file do not appear there: advanced formulas, conditional formatting with color scales, data validation dropdowns, frozen header rows and professional typography. To see them, open the actual Excel file, which is significantly more polished than the preview.